# Self-test: diagnosing MCP tunnels on Claude Platform

These exercises cover MCP tunnels, which are in research preview. In the stack, cloudflared connects outward to the tunnel edge and a proxy forwards requests to upstream MCP servers.

**1. A request fails and nothing else is known. In what order do you investigate?**
Begin with the outbound connection to the tunnel edge. Move on to the inner TLS from Anthropic to the proxy. Finish with routing and IP validation toward the upstream MCP server.

**2. Callers receive HTTP 500, and cloudflared logs `No ingress rules were defined`. What is missing?**
A local target for cloudflared. Give its service `--url http://localhost:8080` along with `network_mode: "service:mcp-proxy"`.

**3. The proxy logs `IP validation failed: <ip> is not a private address`. What happened?**
The upstream MCP server resolved to an address outside RFC1918. If the address is legitimate, add the narrowest CIDR that covers it to `upstream.allowed_ips`. That setting replaces the RFC1918 default, so list the private ranges your other servers use too.

**4. The federation rule's audience is `https://api.anthropic.com`, the Helm chart is at its defaults, and the setup Job's token exchange fails. Why?**
The chart defaults to `api.anthropic.com` with no scheme. Set `api.wif.audience` to match the rule.

**5. After fixing that, what comes before a retry?**
The failed pre-install hook Job remains, readable with `kubectl logs job/mcp-tunnel-setup -n mcp-tunnel`. Helm does not manage hook resources, so remove it yourself:

```bash
helm uninstall mcp-tunnel -n mcp-tunnel
kubectl -n mcp-tunnel delete job mcp-tunnel-setup
```